**Q: I want to compare two Claude models by changing `MODEL` in the orchestration mode example and rerunning. Will I get fresh subagent answers?**

Not for prompts that are already journaled. The Python example for the Claude API stores subagent results in a local JSON journal, and the lookup key comes from the prompt text and nothing else:

```python
key = hashlib.sha256(prompt.encode()).hexdigest()
```

Neither the model name nor the effort level feeds into that hash. If you move `MODEL` away from `claude-opus-5-6`, or change `EFFORT` from `xhigh`, an identical subtask prompt still returns the result recorded under the old settings. Delete the journal file between comparisons.

The match is also strict in the other direction. A single altered word or character gives a different hash, so a rephrased subtask is a cache miss and the subagent runs again.